**Dropping an old tool result while keeping a record of the call**

An agent on the Claude API may be finished with the contents of a large tool result while the fact that the tool was called still matters. Replacing the older result with a short placeholder frees the space and keeps the call visible to the model. That is what the `clear_tool_uses` edit does. It belongs to context editing, which is in beta under `context-management-2025-06-27`, and every clear it performs invalidates the prompt cache from the edited point onward.